A travel-booking site exposes a public URL that starts its itinerary agent's worker. The developer realizes that anyone who finds the URL could post a fake notification, and he is about to write his own signature check.

The Anthropic Python SDK provides that check for webhook-triggered self-hosted workers in Claude Managed Agents (beta). `client.beta.webhooks.unwrap()` takes the decoded raw body and the request headers, verifies the payload, and returns the event. If verification fails, the handler catches `standardwebhooks.WebhookVerificationError` and answers with status 401. The `standardwebhooks` package comes with the `anthropic[webhooks]` extra, and the host needs the signing key exported as `ANTHROPIC_WEBHOOK_SIGNING_KEY`.

```python
import standardwebhooks

try:
    event = client.beta.webhooks.unwrap(raw.decode(), headers=headers)
except standardwebhooks.WebhookVerificationError:
    return {"error": "signature verification failed"}, 401
```

These lines sit inside the handler function, where `raw` is the request body as bytes, `headers` is a dictionary of strings, and `client` is an `anthropic.AsyncAnthropic` instance.